To send copies of a workspace's transcripts and cases to a particular External Storage, the Anthropic Terraform provider needs an identifier for that storage. Normally the identifier begins with `estrg_`. On Claude Platform on AWS, though, storage with a `provider_config.type` of `aws` is identified by its bucket ARN instead, and the `<partition>` part is the partition of the region that holds the bucket:

```
arn:<partition>:s3:::<bucket_name>
```

Either form goes into `external_storage_id`, an optional string found at `inference_data_privacy.transcripts_storage.external` on the `anthropic_beta_workspace` resource.